**I'm new to all this. After `/discord:configure` shows my status, will it tell me what I'm supposed to do next?**

It will. The status report of this skill, from the Discord plugin for Claude Code, ends with a concrete next step chosen from three states.

If no bot token is saved, you're told to run `/discord:configure <token>` with the token from the Developer Portal → Bot → Reset Token. If the token is set, the policy is `pairing` and nobody is allowed yet, you're told to send your bot a direct message on Discord; it replies with a code, which you approve with `/discord:access pair <code>`. If the token is set and someone is allowed, the message is: "Ready. DM your bot to reach the assistant."